Inject-then-remove reminders are an anti-pattern in Claude API tool loops. The application adds a nudge to the history for one request and strips it out on the next, which edits the history. Since prompt caching matches on an exact prefix, the cache misses from the position of the removal onward. On Claude Opus 5.5 and 5.6, Sonnet 5.5 and 5.6, Fable 5.1 and 5.2, Mythos 5.1 and 5.2, and Haiku 5.5, every thinking block after that point is invalidated too. Reminders that have been sent should stay in the transcript.